**Q: I want a script to ask Claude something and save the answer. I figured I'd call `open` on a `claude-cli://` URL and grab the result. Will that work?**

A deep link is the wrong tool for that job. This macOS command, for instance, opens Claude Code in a new terminal window:

```bash
open "claude-cli://open?repo=acme/payments&q=review%20open%20PRs"
```

The prompt is pre-filled but not sent until someone presses Enter, so the link suits a person who will read the prompt and work in the session.

Use Claude Code's non-interactive mode instead. It runs Claude from a script and lets you capture the output without opening a terminal. Launching a deep link from a script or alias remains useful when the goal is to hand a person a prepared session.